To remove a retired management key from a Claude Console organization, open https://platform.claude.com/keys/admin-keys. That address is the Claude Console's Admin keys page, the place for deleting a Console Admin API key. The Console's **API keys** page is a different one: it lists Developer API keys, which work with the APIs that call Claude, such as Messages and Files.